**How to connect, inspect and query with the SingleStore plugin for Claude Code**

Three of the slash commands in SingleStore's plugin for Claude Code cover the path from a new connection to a first answer from a database. The plugin includes a connector that points at `mcp.singlestore.com`, and its listing offers a hosted MCP (Model Context Protocol) connection. One reasonable order for the commands follows.

**1. Connect.**

```
/singlestore-setup
```

This command connects to SingleStore via the hosted MCP. It verifies your OAuth sign-in, selects an organization, and reports capabilities.

**2. Look at the schema.**

```
/singlestore-explore
```

Running this command produces a summary of the database schema. The summary includes shard keys, sort keys and indexes.

**3. Ask a question.**

```
/singlestore-query
```

Here a request written in natural language becomes SQL that goes through MCP. The SQL is read-only, so the command suits questions about data and is not a way to change it.

Each step has a different output. Setup ends with a report of capabilities, exploration ends with a schema summary, and querying turns plain wording into read-only SQL. If you are unsure what the connection offers, the capability report from `/singlestore-setup` is the place to check.